**What's left between `pg_restore` finishing and starting the old release?**

*Rolling back self-hosted Claude Managed Agents. The backup loaded cleanly into a second database and I'm tempted to just bring the server up.*

Three stages come before the old server starts. First, swap the databases, so the restored copy carries the name your connection settings already use. Second, revoke outdated credentials: any vault credential you replaced or removed since the backup, plus the restored worker token signing key if you replaced that key. Third, stop schedules and workflows by pausing scheduled deployments and ending dynamic workflow runs that must not continue.

That third stage depends on the backup's release. It applies when the backup was taken on 0.20.0 or later, and you skip it for a backup from an earlier release.